**Q: Do Zoom Events speakers follow the usual pattern, with separate scopes for list, get, create, update and delete?**

They do. The granular OAuth scopes reference in the partner-built Zoom plugin, kept in Anthropic's knowledge-work-plugins repository, shows five Speakers endpoints with five different scopes:

| Endpoint | Scope |
|---|---|
| List speakers | `zoom_events:read:list_speakers` |
| Get a speaker | `zoom_events:read:speaker` |
| Create a speaker | `zoom_events:write:speaker` |
| Update a speaker | `zoom_events:update:speaker` |
| Delete a speaker | `zoom_events:delete:speaker` |

The plural `list_speakers` appears only in the listing scope, and the rest use the singular `speaker`. Any of the five can also be found with an `:admin` suffix, such as `zoom_events:read:speaker:admin`.